In Anthropic's clinical-trial-protocol skill (anthropics/healthcare repository), planned study closure is described as a list of eight items. The last participant completes the last visit, all data are collected and entered, all queries are resolved, and the database is locked. Statistical analysis is performed, the final study report is prepared, close-out visits take place at all sites, and study records are archived. The list sits in subsection 10.2, apart from the procedures for early termination.